**Installation preferences for organization plugins in Claude**

On Claude Team and Enterprise plans, owners distribute plugins through an organization plugin marketplace, and Cowork and Skills must both be enabled before they can. Every plugin carries an installation preference, which decides how members meet it. There are four: "Installed by default," "Available to install," "Not available" and "Required."

Members browse plugins on the Discover tab in Customize > Plugins. A plugin marked "Available to install" waits on Discover until a member adds it. Plugins marked "Installed by default" or "Required" show up in the member's list with no action needed. Members can't edit any organization-managed plugin, a rule that keeps conflicting changes out of shared tooling.

"Required" is the strictest preference. The plugin carries the label "This plugin is required by your organization," and members can neither turn it off nor remove it. It also remains on in Claude Code sessions that sync the member's account plugins.

The Claude Code reach deserves attention. Both "Installed by default" and "Required" plugins install in Claude Code for users who sign in with their Claude account. There, the plugin's hooks, sub-agents and MCP servers run on the user's own computer, and a "Required" plugin can't be disabled. An admin should therefore review a plugin's hooks before making it "Required."

A preference covers the plugin as a whole and never a single version. Moving a plugin out of "Not available," or giving more groups access to it, lets the newly admitted members open its earlier versions too. That includes versions added while the plugin was hidden.